After waving off a reported bug on his pull request, a backend developer named Tobias expects it to vanish and the number of required approvers to fall. Neither happens, and he asks why.

In the pull request review crew (`pr-review-crew` in anthropics/claude-quickstarts), a `/crew dismiss` comment takes effect in two stages. At once, the dismiss job lists the finding in the crew's single comment, with who dismissed it and why. From the crew's next run on the pull request, which is the next push or a retarget to another base branch, the finding leaves the offer of fixes and no longer counts toward the exit code.

The finding stays in the comment, listed as dismissed and by whom, so a reviewer still sees it. A dismissal never lowers how many people must approve.